While trying out a new Terraform module, a freelance infrastructure consultant only needs a handful of his client's roles to check that his output looks right. Later, the finished module should pull in every role. He wonders how to control the number returned.

The `anthropic_rbac_roles` data source in the Anthropic Terraform provider lists RBAC (role-based access control) Roles and takes a single optional argument, `max_items`. It is a Number that sets the maximum number of items to fetch. For his trial run he can cap the list:

```hcl
data "anthropic_rbac_roles" "sample" {
  max_items = 5
}
```

For the finished module he can remove the argument or set it to 0, because both an unset value and 0 fetch all items. A value of 0 therefore does not produce an empty list. The provider is in public beta and may have breaking changes.